**Capacity worksheet: what fills a Claude Opus 5.6 request before the user types**

Use these three lines when you size an agent for Claude Opus 5.6 on the Claude API.

**Line 1: strict tools.** Count the tools that you send with strict tool use, the feature that holds tool calls to a schema. Claude Opus 5.6 has higher schema complexity limits than Claude Opus 5.5.

| Model | Strict tools allowed in one request |
|---|---|
| Claude Opus 5.5 | 20 |
| Claude Opus 5.6 | 256 |

A warehouse agent with 90 strict tools is over the count for Claude Opus 5.5 and within it for Claude Opus 5.6.

**Line 2: text that you didn't write.** The API puts a short note into the system prompt of Claude Opus 5.6, stating the model's approximate writing speed. You can't remove this line from the worksheet. No request parameter disables the note, and leaving out your system prompt doesn't help either, since the model still receives it. Claude Opus 5.6 might also mention its speed or repeat the note in a reply, so a reference to writing speed in your logs doesn't have to come from your own prompt.

**Line 3: where the note counts.** Enter it in two columns and leave the third blank:

- *Context window:* yes, the note's text takes up room.
- *Task budget, if you set one:* yes, the text counts toward it.
- *Bill:* no, you aren't charged for the note's text.

Keep the cost column separate from the space columns. A worksheet that estimates remaining context from billed text alone leaves the note out, because the note is free of charge but still occupies the context window of Claude Opus 5.6.